# Case notes: four visits to Claude Console in search of the Compliance API

Four people opened `platform.claude.com` to set up the Compliance API, with four different results.

**Case A: it worked.** Ines is an organization admin of a standalone Claude Console organization on the Claude API. She turned on the **Compliance API** toggle at `platform.claude.com/data-controls/compliance`, which took effect immediately. Her second and last step was a new Admin API key, which reaches the Activity Feed.

**Case B: a parent exists.** Tomas, also an admin, found no **Compliance API** section. His organization is linked, meaning that it is a workload organization under a Claude Enterprise parent, and it does not have Enterprise Frontier Safeguards. Such an organization has nothing to turn on in Claude Console. Enabling the API at the parent covers every linked claude.ai and Claude Console organization, so Tomas asked the people who manage the parent. His account team was the alternative.

**Case C: both checks passed.** Mei's Claude Console organization on the Claude API showed a page-not-found error. She confirmed that she has the admin role and that her organization has no parent. Self-service enablement is open to Claude Enterprise organizations and to eligible standalone Console organizations, and hers might not be eligible. She contacted Anthropic support, though her account team could also have taken the question.

**Case D: the wrong site.** Dele, a Claude Enterprise primary owner, looked for his parent organization in order to create a Compliance Access Key. Parent organizations never appear in Claude Console, and they hold no workloads, Claude API keys or Admin API keys. He created the key in claude.ai, on the **API** page under **Organization settings**.